Data handling terms for Claude Managed Agents (beta) cover session threads and apply to three endpoints: `/v1/agents`, `/v1/sessions`, and `/v1/environments`. For HIPAA the status is not eligible, and that status extends to every Managed Agents sub-feature. For zero data retention (ZDR) the status is also not eligible, with a single exception: self-hosted Managed Agents under Legacy ZDR.